**I figured prompt updates in Claude Managed Agents wait for an admin's sign-off before they go live. Where do I set the approvers?**

There is nowhere to set them, because `agents.update` has no built-in approval workflow. Any API key in the workspace can call it and create a new version of the agent's prompt. Whether that version reaches traffic depends on how callers create sessions. Those passing the bare agent ID to `sessions.create` (`agent=AGENT_ID` in the Python SDK) get the latest version, so they pick up the new prompt on their very next session. Those passing `{"type": "agent", "id": AGENT_ID, "version": 1}` stay on version 1. To get a sign-off step, pin production callers to an explicit version and review changes to that number.